A QA engineer is building a test bot in which Claude operates both a desktop and a web browser. Her dispatcher looks only at the tool's name, and she wants to know how to tell which group of actions a call belongs to.

The Claude API provides this on the call itself. Computer use and browser use are toolsets, each made of member tools. A `tool_use` block (Claude's request to run a tool) for one of those members has an extra field, `toolset_name`, whose value is `"computer"` or `"browser"`. The block's `name` holds the specific member that Claude is calling, for example `screenshot` or `navigate`. Her dispatcher should therefore read both fields: `toolset_name` to identify the toolset, and `name` to pick the member action within it.